**`Not executed: an earlier computer action in this turn failed.` and when to send it**

This string is the reply an application gives to `tool_use` blocks it skipped under `computer_toolset_20260801`, Claude's computer use toolset. A single response can hold several such blocks, called a batch action, and the agent loop iterates over all of them instead of reading only the first. They run sequentially until one fails. Execution stops there, and every remaining block is answered with the string:

```text
Not executed: an earlier computer action in this turn failed.
```

For a loop that can't run batches yet, the tool parameters offer a way to limit Claude to one action per turn.